A team running Claude Opus 5.5 for coding work can size a spending change from Anthropic's SWE-bench Pro subset results, all stated against `high`. Giving up about 2.5 points brought cost per task to about 70%, which is the `medium` setting and the model's default. Giving up about 8 points brought it to about a third, which is `low`. Gaining about 1.4 points meant paying 2.5 times as much, which is `xhigh`. The ratios were computed from unrounded costs. The control behind all four positions is the effort level, chosen per request on Claude Platform.